Paging code written around `first_id`, `last_id` and `has_more` for Admin API member lists does not carry over to Claude Enterprise groups or custom roles. Those two kinds of list hand back a value with each response, which you send unmodified in the `page` parameter to get further results, stopping once it comes back `null`. That opaque cursor is the response field `next_page`.